No HIPAA eligibility, and no zero data retention (ZDR) eligibility unless the setup is self-hosted Managed Agents under Legacy ZDR: those are the data handling terms for Claude Managed Agents, currently in beta. A developer mapping the terms onto API paths will find three endpoints named as applicable:

- `/v1/agents`
- `/v1/sessions`
- `/v1/environments`